Priya builds a support console on top of an agent session. She wants one panel to show a live feed for a single thread of that session, and so far she has been refreshing by hand to see what happened.

The Claude API has a beta endpoint for this in Managed Agents, called Stream Session Thread Events. It is a GET request to `/v1/sessions/{session_id}/threads/{thread_id}/stream`, and it delivers the events of one thread within a session as server-sent events. Because the path names one thread, her panel gets that thread's stream.

```bash
curl https://api.anthropic.com/v1/sessions/$SESSION_ID/threads/$THREAD_ID/stream \
    -H 'anthropic-version: 2026-10-21' \
    -H 'anthropic-beta: managed-agents-2026-04-01' \
    -H "Authorization: Bearer $ANTHROPIC_API_KEY"
```

Priya opens this connection from her backend and renders each server-sent event in the panel as it comes in.